**Scaffold order in `k12-lesson-differentiation` tier documents**

The `k12-lesson-differentiation` skill in anthropics/k12-teacher-skills imposes a strict block order on its tier documents, the three leveled student worksheets defined in `differentiation.json`. For each task N there is at most one scaffold block, followed by the task pulled through its `shared` key. Multiple supports are merged into one labeled block, so two "Before Task N" blocks never occur. A scaffold must never come after its target task, and nothing may sit between a scaffold and its task.